**Code tab permission prompt for commands that Auto mode blocks**

The permission prompt for blocked commands arrived in the Code tab with Claude Desktop v19.39161.1 (2026-12-17), as an addition for third-party (3P) deployments. It appeared when Auto mode blocked a command, and it gave the person the chance to allow that command. The release made one exception: scheduled runs did not ask, so the prompt was not shown for a command blocked during a scheduled run.